A platform engineer has changed how an action behaves, and it works on his laptop. His remaining doubt is whether it will also work on GitHub itself, and the change is not merged anywhere yet.

The contributing guide for Claude Code Base Action asks for two rounds of testing when the action is modified. The first is local, with the test script that runs the workflow using Docker:

```bash
./test-local.sh
```

The second round happens in a real GitHub Actions workflow. He creates a test repository and uses his own branch as the action source, so the workflow there runs his modified version:

```yaml
uses: your-username/claude-code-base-action@your-branch
```

He replaces `your-username` with the account that holds his fork and `your-branch` with the branch that contains his change.